After years of running a bakery, Priya is redoing her menus. She made one layout on claude.ai/design and started a slide deck for a wholesale pitch inside Claude. Now she's unsure whether the two pieces of work will end up in different places.

They can end up together, as artifacts. Whenever she starts a new design, design system, or slide deck in Claude, Claude creates it as an artifact. A project from standalone Claude Design also becomes an artifact once she moves it to Claude.

For the menu layout, she opens the project at claude.ai/design, starts the review from the pop-up or the banner at the top, confirms the move, and keeps the tab open until it finishes. The layout then appears on the Artifacts page, called Library for some accounts. The standalone site closes on December 14, 2026, so she should move it before then.